**A pairing conversation about streaming Claude Managed Agents events with the Python SDK**

*Priya:* I call `events.send` with my message and open the stream afterward. Is that wrong?

*Marco:* Reverse it. The stream delivers only events that occur after it opens, so enter the stream's `with` block first and send from inside it while it is live. Then iterate.

```python
with client.beta.sessions.events.stream(session_id=session.id) as stream:
    client.beta.sessions.events.send(
        session_id=session.id,
        events=[{"type": "user.message", "content": [{"type": "text", "text": "Review the auth module"}]}],
    )
    for event in stream:
        ...  # process events
```

*Priya:* What replaces the ellipsis?

*Marco:* A chain of checks on `event.type`. The agent's words arrive as `agent.message`. Its `content` holds blocks, and you print the text ones:

```python
if event.type == "agent.message":
    for block in event.content:
        if block.type == "text":
            print(block.text, end="", flush=True)
```

*Priya:* Our agent also has a custom tool named `run_tests`. How do I see when it is called?

*Marco:* Watch for `agent.custom_tool_use`. The tool's name is in `event.name` and the arguments are in `event.input`. After `import json`, you can turn the arguments into a string for a log line:

```python
elif event.type == "agent.custom_tool_use":
    print(f"\nCustom tool call: {event.name}")
    print(f"Input: {json.dumps(event.input)}")
```

*Priya:* Do those two branches finish the loop?

*Marco:* Four more types matter. `agent.tool_use` and `agent.mcp_tool_use` are tool calls that may be paused until you send a confirmation. `session.status_idle` and `session.status_terminated` tell you when to stop. Break on termination, and break on idle unless `event.stop_reason.type` is `requires_action`.

*Priya:* And if the `for` loop runs out before either status shows up?

*Marco:* The turn may still be running, so reconnect and keep reading.